**Asking Claude for an edit through a Claude Design comment**

*How do I point at one bit of a design and tell Claude to fix it? I left a comment earlier and nothing happened.*

In Claude Design, a comment can carry a change request to Claude. The steps are:

1. Click **Comment**.
2. Click the part of the design you mean.
3. Write what you want changed.
4. Make sure **Send to Claude** is checked, then post the comment.

That checkbox is the thing to confirm before posting, so look at it next time. If Claude doesn't respond to a comment, copy the text and paste it into the chat where the design was made.